**Decision guide: which Claude API spend limit endpoint fits the task**

The Claude API's beta Spend Limits API spreads its work across two path families, `/v1/organizations/spend_limits` and `/v1/organizations/spend_limit_increase_requests`. The cases below match common tasks to calls.

**You want to set a spend limit.** Send `POST /v1/organizations/spend_limits`.

**You want to see the organization's spend limits.** Send `GET /v1/organizations/spend_limits`, which is the same path with a different method.

**You want each member's effective limit and spending so far.** Use List Effective Spend Limits, `GET /v1/organizations/spend_limits/effective`. It reports every member's effective spend limit and period-to-date spend. The per-member row of this report is the `BetaSpendSummary` object.

**You want to see which increases have been requested.** Call `GET /v1/organizations/spend_limit_increase_requests`. The results arrive with the most recent request first.

**You want one particular increase request.** Add its ID to the path: `GET /v1/organizations/spend_limit_increase_requests/{spend_limit_increase_request_id}`.

**You want to grant a pending request.** Send `POST /v1/organizations/spend_limit_increase_requests/{spend_limit_increase_request_id}/approve`.

**You want to refuse a pending request.** Send `POST /v1/organizations/spend_limit_increase_requests/{spend_limit_increase_request_id}/deny`.

These calls can be combined in one review. An administrator might list the increase requests, retrieve one of them, look up the member's period-to-date spend in the effective-limit report, and then approve or deny the request. Both decision endpoints use `POST`, both act on a pending request, and they differ only in the last path segment.